# Decision guide: can this Claude Code session publish an artifact?

Artifacts are interactive pages that Claude Code publishes to claude.ai. Publishing requires every availability condition at once. When any one fails, Claude writes a local HTML file or says that it cannot publish. Work through these questions.

**Which plan are you on?** Pro, Max, Ultra, Team, and Enterprise qualify. On Pro, Max, and Ultra, an artifact is private to you until you share it, and no admin management applies. On Team and Enterprise, artifacts are on by default, but an Owner can switch them off for the organization in claude.ai admin settings.

**How did you authenticate?** A claude.ai account must back the session, so sign in with `/login` in the CLI or desktop app. Claude Tag sessions need no sign-in step. An API key, a gateway token, or a cloud-provider credential rules publishing out.

**Who serves the model?** It has to be the Anthropic API. Amazon Bedrock, Google Cloud's Agent Platform, and Microsoft Foundry don't offer artifacts.

**Is HIPAA or Zero Data Retention enabled for the organization?** If either is, artifacts are unavailable.

**Does the organization use customer-managed encryption keys (CMEK)?** If so, artifacts start out off and become available only when an Owner turns them on for the organization.

**Where is the session running?** The surface is the sixth condition. The Claude Code CLI, the VS Code extension, the Claude desktop app version 1.13576.0 or later, and cloud sessions are supported.